**Are discarded tokens free when a non-streaming request falls back?**

*I do cost estimates for our team. My assumption is that we pay only for what lands in `content`. True for server-side fallback (beta) on the Claude API?*

No. If the first model writes part of an answer and then refuses, a non-streaming response drops that partial output from `content`, but the output is still billed. You can find it in `usage.iterations`, so base your estimate on those entries rather than on the visible text.

The fallback model doesn't receive the dropped output either; it starts without it. What you get in `content` is the `fallback` blocks (the markers of each handover) first, followed by the fallback model's content. A request that enables Resumable Messages follows different rules for which blocks stay in `content`.